A developer at an online bookstore has written wrapper code that signs each Claude request for AWS, assembles the URL from a region, and attaches a header naming the workspace. Other teams want copies in their own languages.

The SDK client for Claude Platform on AWS already does all three. It handles SigV4 (AWS Signature Version 4) signing, region-based base URL construction, and the `anthropic-workspace-id` header, which identifies the workspace a request targets. The client is in beta, and its name depends on the language:

| Language | Client |
| --- | --- |
| Python | `AnthropicAWS` |
| TypeScript | `AnthropicAws` |
| C# | `AnthropicAwsClient` |
| Go | `anthropicaws.NewClient()` |
| Java | `AwsBackend` |
| PHP | `Anthropic\Aws\Client` |
| Ruby | `Anthropic::AWSClient` |
| Rust | `aws::Client` |

Capitalization differs between Python's `AnthropicAWS` and TypeScript's `AnthropicAws`. Each team can set the `ANTHROPIC_AWS_WORKSPACE_ID` and `AWS_REGION` environment variables for the client to read. For Java, the region is read from the environment only through `AwsBackend.fromEnv()`.